On a self-hosted sandbox, a `requires_action` idle (a `session.status_idle` event with that `stop_reason.type`) in Claude Managed Agents has a second meaning. If there is no `agent.tool_use` or `agent.mcp_tool_use` evaluated as `ask`, and no `agent.custom_tool_use` left to answer, the worker failed the work item that it claimed. The typical cause is a memory-store mount error, logged only on the worker host. The client should not `continue` forever. It surfaces the failure, the host gets fixed, and a `user.interrupt` event re-queues the work.